Microsoft Foundry, the Claude API and Claude Models on Google Cloud (Google managed) form the model-specific list of places where one preview model can search the web. Among the two Google Cloud offerings, the one named here is the Google managed one. A developer planning to use the web search tool on any of these three platforms can pair it with that model, Claude Mythos Preview.